An application that handles the parties, the rent terms and the special provisions of each sublease separately needs a way to locate those parts in a generated summary. Post-processing code can do so when every part has marked boundaries, and the summaries then come out structured, uniform across documents, and adaptable to the use case. Anthropic's example gets those boundaries by prompting Claude Opus 5.6 to output each section inside XML tags, for instance `<parties involved>`.